A children's drawing app needs an automated tester that can pull a sticker straight across the canvas and also trace a zigzag with the brush held down.

Both are covered by the computer use toolset (`computer_toolset_20260801`) with Claude Opus 5.5 on the Claude API. The sticker move fits `left_click_drag`, which presses at `start_coordinate`, drags to `coordinate`, and releases, with optional modifier keys in `text`:

```json
"input": {"start_coordinate": [200, 300], "coordinate": [600, 300]}
```

For drags that this member can't express, such as the zigzag, `left_mouse_down` and `left_mouse_up` press or release the left button. Both take empty input (`{}`) and act at the cursor's current position, so the cursor is placed first with `mouse_move`. That member takes `coordinate: [x, y]`, moves without clicking, and also handles hovering, for example over a color swatch.